**Sealed Safety Data storage**, found on a workspace's **Enterprise Frontier Safeguards** card, sets the destination for Sealed Safety Data: prompts, responses, and model reasoning encrypted in Anthropic's format. The setting is required, and the only choice it offers is your own storage. Anthropic-managed storage isn't among the options. Enterprise Frontier Safeguards is in beta.